A request such as "what bill does this tx pay", "match AP/AR", "set up this tx as AP" or "match this invoice to a transaction" shows that a user wants an invoice or bill tied to a blockchain transaction. Matching, linking, closing, reconciling and syncing all count. Where that accounts payable or receivable (AP/AR) intent is explicit, and only there, the skill meant to trigger in the TRES Finance plugin for Claude Code is tres-invoice-bill-matching.